**Q: New to the Agent SDK. How do I show when a cron job runs next? Also, the fields of an MCP server's form reach my UI in scrambled order.**

Version 0.3.299 of the TypeScript Claude Agent SDK added a field for each problem.

The CronCreate and CronList tool outputs gained `nextFireAt`, the time of the next run in epoch milliseconds. It is optional, so handle outputs that lack it.

The `elicitation` control request gained `property_order`, which gives a form's field names in the order the MCP server listed them. It exists for hosts whose transport keeps no JSON object key order, which fits your symptom. Lay out the form by `property_order` instead of by key order.